When the supplier blamed for a quality problem turns out to be the sole qualified source for the part, the buyer hears that before seeing any RFQ package, since it is regarded as the gravest form of single-source risk. More generally, discovering that just one supplier is qualified counts as a result in itself and gets a loud flag. Claude follows these instructions under the `supplier-quote-request` skill in the Claude for Manufacturing plugin, which prepares requests for supplier quotes.